**Is this the right private key for the certificate?**

Before deploying a self-issued `tls.crt` and `tls.key` to an MCP tunnel in Claude Enterprise, make sure that the two files form a pair. The OpenSSL 3 test below takes the public key from each file and compares them. Two outcomes count as a failure: no message is printed, or you are prompted for a passphrase. A pass is the message `key matches` without any such prompt.

```bash
[ "$(openssl x509 -in tls.crt -noout -pubkey)" = "$(openssl pkey -in tls.key -pubout)" ] && echo "key matches"
```